No customer names travel to Anthropic when a company on Claude Platform works out who qualifies for zero data retention (ZDR) by matching. The company compares domains and legal names locally, using tools of its own or a script supplied by its account team. The file it compares against has restrictions: checking eligibility is the only allowed use, and access is limited to those in the organization who need it for the check. That file, confidential under the company's Agreement with Anthropic, is the eligibility list.